The two founders of a language-practice app built their subscription tiers around an expected jump in model costs. Their forecast shows Claude Sonnet 5 becoming 50% more expensive from September 2026, and a draft email warns subscribers of a matching price rise.

That forecast row is out of date. At launch, Claude Sonnet 5's price of $2 per million input tokens and $10 per million output tokens was announced as introductory pricing through August 31, 2026. An increase to $3 and $15 had been scheduled for September 1, 2026. The increase will not occur, and $2/$10 is now the standard price of Claude Sonnet 5.

For a month with 30 million uncached input tokens and 6 million output tokens, the founders should plan on $60 plus $60, or $120. The canceled $3/$15 rates would have given $180.